# Which computer tool fits the task? A decision guide for the Claude API

The computer toolset in the Claude API beta Messages reference splits screen interaction into separate member tools. This guide covers four of them: `screenshot`, `zoom`, `scroll` and `triple_click`.

**Is a view of the screen needed?** The `screenshot` tool takes a screenshot of the screen. Its input type is `BetaComputerScreenshotInput`.

**Is only one area of interest?** The `zoom` tool captures a specified rectangular region instead of the screen as a whole.

**Is a detail too small to read?** This also points to `zoom`. The tool does more than crop, because the cropped rectangle is enlarged until it fills the image budget so that fine details become legible.

**Does the view have to move?** Use `scroll`, whose input type is `BetaComputerScrollInput`. The tool's description rules out a keyboard substitute by saying not to scroll with PageUp or PageDown.

**Is a triple-click required?** The toolset has a dedicated member for it. `triple_click`, with input type `BetaComputerTripleClickInput`, triple-clicks the left mouse button.

**Should the action happen at a particular point?** Both `scroll` and `triple_click` accept a `coordinate`, an (x, y) position in pixels, and act there. Omitting `coordinate` makes either tool act at the current cursor position.

| Goal | Member tool |
|---|---|
| See the screen | `screenshot` |
| See one rectangle, scaled up | `zoom` |
| Move the view | `scroll` |
| Triple-click the left button | `triple_click` |